**If the Enterprise Admin Console supports a Claude Desktop key, it accepts any valid value for it, correct?**

Not quite. The hosted configuration, which the Enterprise Admin Console uses to manage Claude Desktop on third-party (3P) deployments, refuses some values even for keys that it can hold. Two examples:

- an API key or token placed in a request header,
- the Claude API chosen as the inference provider.

So the "Admin Console" badge on a key such as `inferenceProvider` tells you that the key works with the console, while a particular value, here the Claude API, can still be refused. These two cases are examples and not a complete list.